`BatchCreateParams.builder()` is the outermost of three nested builders in an Anthropic Java SDK submission to the Claude Message Batches API. Its `.addRequest(...)` takes a request from `BatchCreateParams.Request.builder()`, which sets `customId` and `params`. Innermost, `BatchCreateParams.Request.Params.builder()` holds the model, token limit and user message. The finished object goes to `client.messages().batches().create(...)`, where `client` is the SDK client, and a `MessageBatch` comes back.

```java
MessageBatch batch = client.messages().batches().create(BatchCreateParams.builder()
    .addRequest(BatchCreateParams.Request.builder()
        .customId("request-1")
        .params(BatchCreateParams.Request.Params.builder()
            .model("claude-opus-5-6")
            .maxTokens(16000L)
            .addUserMessage("Summarize climate change impacts")
            .build())
        .build())
    .build());
```